# Three adversaries, three barriers: a thought exercise on MCP tunnels

An MCP tunnel on Claude Platform (a research preview on the Claude API) links a workspace to Model Context Protocol (MCP) servers in your private network. Every request through it is protected by three independent layers. Picturing one adversary per layer shows what each is for.

**The stranger at the entrance.** An unauthorized client tries to reach the tunnel. It meets outer mTLS (mutual TLS), which runs between Anthropic and the transport provider and is combined with IP validation.

**The listener along the route.** The transport runs on Cloudflare's network, so suppose that the transport provider, or any other network intermediary, tried to inspect a tool call. Inner TLS blocks this. It starts at Anthropic's back end and ends at the proxy, Anthropic's routing component that runs inside your network. Only you hold the certificate that the proxy uses to terminate inner TLS, so Cloudflare cannot read requests or responses. There is also no early period of unencrypted traffic: until a CA certificate is registered, Anthropic does not connect to the tunnel at all. A stack with programmatic access generates and registers that CA certificate by itself. In a manual setup, you register the CA in the Claude Console and provide a server certificate that it signed.

**The caller already inside.** Some traffic is authenticated to the tunnel but should not be using a given tool. Neither TLS layer addresses that case. OAuth on each MCP server does, as a separate layer.

Two limits remain after all three barriers are in place. Cloudflare still receives connection metadata, even though payloads are closed to it. And MCP tunnels on Claude Platform are not eligible for zero data retention (ZDR).